**Q: What happens if long-run growth is set above the discount rate in the dcf-model skill's view?**

The dcf-model skill in Anthropic's anthropics/financial-services repository warns that a terminal growth rate greater than WACC (the weighted average cost of capital) creates infinite value, and it counts this among the common growth assumption flaws in a discounted cash flow model. It names four others. Projected growth rates may be inconsistent with the company's historical performance. The model may ignore industry growth constraints. Revenue growth may not be aligned with unit economics. Finally, margins may be assumed to expand without any operational justification. The skill tells Claude to re-read its list of common mistakes before starting any DCF build.